On a site visit, a building surveyor's message with two photos failed to send, and he later deleted the task. He wonders whether anything from it remains on his laptop. In Claude Desktop on third-party (3P), `Local Storage/` in the application-data directory can hold the text and file paths of a Claude tab message that failed to send, or that Claude hadn't read when the app quit. From version 20.3155.0, `IndexedDB/` can hold the message's pictures too. The app keeps the message and its pictures until the user sends or discards the message, for about a week at most. In version 20.10192.0 or later, that can extend to 37 days, in some cases even after the task is deleted, so his text and photos may still be there.